Seven Anthropic SDKs ship a beta tool runner for the Claude API, and only four let your loop code deny a tool call by supplying the results itself. Java and Ruby skip the function when you do so, while TypeScript and PHP skip it provided that no call is left without a `tool_result`. Python and C# accept your messages but still execute the function, and Go lacks the mechanism entirely. The technique, where your code sends the assistant message plus the tool results in place of the runner, is called a take-over.